The operations director of a housing nonprofit has seen staff attend trainings and change nothing afterward. Before asking her team to spend 45 minutes on another one, she wants to know what each person will have in hand at the end.

Anthropic's webinar "Claude for Nonprofits: A Staff Guide to Making Claude Useful on Day One" names four takeaways. Attendees leave with one piece to send this week. They also leave with one thing to do again next week, which the webinar page says is there "so it sticks." The third is an understanding of what their organization's AI use policy lets them put into Claude. The last is a short note for whoever manages their account. To get the first takeaway, each staff member brings the piece that's due, and the session is available on demand.